A market research agency invoices clients from a count of finished agent sessions, incrementing a counter whenever a "session ended" notification lands. At month's end the counter is short by several jobs, all from an afternoon when the load balancer was down. No error or warning ever arrived.

Claude Managed Agents webhooks are not a durable log. Each event gets up to three delivery attempts per endpoint, and after the last attempt fails the event is dropped. It is not queued for later, and nothing signals that it was lost.

An application that must observe every transition should reconcile by listing or fetching the resource. The agency can keep `session.status_terminated` webhooks for prompt updates (they fire on completion or on error) and add a periodic job that checks its open jobs through the Python SDK:

```python
session = client.beta.sessions.retrieve(session_id)
```